**A conversation about a bloated prefix on the Claude API**

*Two engineers are looking at a warranty-support agent. Its prefix, the system prompt and tool definitions sent ahead of every conversation, has grown for a year.*

**Junior:** The system prompt has a paragraph explaining each tool. Doesn't Claude need those?

**Senior:** It already has them. Tool schemas render into the request, so prose that restates them makes the prefix longer and nothing else. Delete the recaps.

**Junior:** The schemas themselves are big too, since we added an MCP server.

**Senior:** How big? Past roughly 10K tokens, tool search pays: put `defer_loading` on the rarely-used tools and their definitions load only when needed. MCP servers get to that size fast. Under it, the search step is overhead.

**Junior:** And the warranty manual? I assumed we'd move it behind a tool.

**Senior:** A tool or skill would let Claude pull sections on demand, which is right when calls touch a small part of it. If most calls consult most of the manual, keep it inline, because a document in the cached prefix is cheap. Keep it inline too if the eval shows misses on cases that hinge on rules Claude now has to go looking for.

**Junior:** What about the instructions? They were written for the older model we used before.

**Senior:** Then run the `prompt-audit` subcommand, which gives you a report and a proposed diff. Prompts written for an older model make a newer one over-work. In Anthropic's support-desk evaluation, prompts carried over unaudited cost noticeably more per ticket on the newer model with no change in accuracy. The audited versions were cheaper and, in one migration, more accurate. I'd skip the audit only for a small, recently audited prompt surface, and ours is neither.